**Decision guide: which Managed Agents stream and which preview type**

Live previews in Claude Managed Agents send early events while the model is generating, ahead of the finished (buffered) event. Choosing them comes down to three questions.

**Does anyone watch the text appear?** If the client only needs finished replies, previews can be skipped. The buffered `agent.message` is the authoritative record whether or not previews are on, and a stream read without them is still complete and correct.

**Whose text needs to be seen?** Previews are scoped to a thread, and each connection previews only the thread that it reads.

- For the primary thread, use `GET /v1/sessions/{id}/events/stream`.
- For a subagent in a multiagent session, open that subagent's own stream at `GET /v1/sessions/{sid}/threads/{tid}/stream`. A child thread's previews are never cross-posted to the session-level stream.
- For both, open one connection per thread. Each endpoint accepts the `event_deltas[]` query parameter that enables previews, and each connection should have its own accumulator instance (the object that assembles text fragments).

**Is the goal text or a progress indicator?** Previewing `agent.message` yields an `event_start` followed by `event_delta` events that hold incremental text. Previewing `agent.thinking` yields only the `event_start`, which signals that thinking has begun. No deltas come after it, and the buffered `agent.thinking` event that ends the preview holds no thinking content. That type suits a "thinking" indicator, but it cannot fill a panel with the agent's reasoning, because there is nothing in it to read.